Priya built a support agent with hundreds of internal tools. One of them issues refunds, yet the agent keeps acting as if it can't. The tool is registered under a cryptic internal code name with a two-word description.

Her agent runs on the Claude Agent SDK, where tool search is on by default on supported models and platforms. Tool search withholds tool definitions from the context window, and the agent looks up tools when a task calls for them. That lookup compares the agent's query with each tool's name and description, so the wording of those two fields affects whether a tool gets found. Priya should rename the tool after what it does and rewrite its description around the words a refund request would use. Tool search covers every registered tool, whether it comes from a remote MCP server or a custom SDK MCP server.